**Why dictation or icon search may be missing from a Claude Office add-in**

If icons in Claude for PowerPoint are built out of shapes, dictation is absent, and work can't carry across Office apps, the connection path explains it. These three gaps appear when the add-ins connect through Bedrock, Vertex AI, Microsoft Foundry or an LLM gateway, and also for members whose organization manages the add-in from the Enterprise Admin Console. The next step for an affected team is a conversation with its Claude admin about the right sign-in path. Icon search, dictation and working across apps otherwise come with Claude account sign-in.